**Shortening a long conversation that contains thinking blocks**

A developer who shortens a conversation with Claude Haiku 5.5, a model with preserved thinking, might replace old turns with a summary and send the recent turns as they were. The thinking in those recent turns then follows content that has changed. One option is to strip the thinking blocks out of the turns being retained, and the other is to have the Claude API produce the summary. Either choice, for trimming, collapsing, or summarizing, prevents a failed prefix check.